When choosing event subscriptions for a Claude Managed Agents webhook endpoint, a developer can pick notifications about sessions, vaults, vault credentials, agents, deployments, deployment runs, environments and memory stores. Change notifications are narrower: only sessions, agents, deployments and environments report updates. In `data.type` terms, the resource prefixes are `session`, `vault`, `vault_credential`, `agent`, `deployment`, `deployment_run`, `environment` and `memory_store`, and the update events are `session.updated`, `agent.updated`, `deployment.updated` and `environment.updated`.